**New to Claude Code here. A coworker mentioned agent teams, but I don't seem to have them. Do I have to switch something on?**

You do. Agent teams are an experimental Claude Code feature, and they stay disabled until you opt in. The switch is the environment variable `CLAUDE_CODE_EXPERIMENTAL_AGENT_TEAMS`, set to `1`. To try the feature in one terminal session on macOS, Linux, or WSL:

```bash
export CLAUDE_CODE_EXPERIMENTAL_AGENT_TEAMS=1
claude
```

In Windows PowerShell, run `$env:CLAUDE_CODE_EXPERIMENTAL_AGENT_TEAMS = "1"` before `claude`. The assignment prints nothing when it succeeds, so run `echo $CLAUDE_CODE_EXPERIMENTAL_AGENT_TEAMS` in the same bash shell if you want confirmation.